Before moving an existing Claude Messages API request into bulk asynchronous processing, check it for a few settings. Remove `stream`, `speed` and `fallbacks`, and replace `max_tokens: 0` if it appears. Drop any use of async tools, meaning the wait tool or `status` on a `tool_result`. None of these are allowed in a request submitted through the Message Batches API.